**Briefing: the loud gate in `/ip-legal:takedown --send`**

*What it is.* Step 7 of send mode in the ip-legal plugin's takedown skill (anthropics/claude-for-legal) is a warning block that the skill calls a "loud gate". It appears before delivery under the heading "BEFORE THIS TAKEDOWN GOES ANYWHERE". Its message is that signing and sending a DMCA takedown is a sworn declaration with specific legal consequences, not a routine administrative step.

*The risk it describes.* The gate warns that 17 U.S.C. §512(f) creates liability for knowing material misrepresentations. A takedown aimed at material that is actually licensed, owned by someone else, or fair use is, it says, the fact pattern §512(f) was written for. It also states that people have been sued, and have lost, for bad-faith takedowns, and it cites three cases:

- *Lenz v. Universal*, 801 F.3d 1126 (9th Cir. 2015)
- *Online Policy Group v. Diebold*, 337 F. Supp. 2d 1195 (N.D. Cal. 2004)
- *Stephens v. Clash*, 796 F.3d 281 (3d Cir. 2015)

*What the user confirms.*

1. The user owns the copyright or holds an exclusive license with takedown authority.
2. The accused use is unauthorized, after a check of licenses, grants and prior consents.
3. Fair use was considered per *Lenz*, and the conclusion is on the record.
4. Whoever has authority to sign approves sending.

*Who approves.* The gate names an approver drawn from the practice profile, the configuration written by the plugin's cold-start interview. The entry used is Enforcement posture → Approval matrix → "DMCA takedown (ordinary)". Any automatic escalations in the profile that the matter triggers are listed too.

*Effect.* Claude is told not to write the final output until the user has explicitly engaged with the gate.